The `--transform` option on `ant`, the Anthropic CLI, accepts a GJSON path and extracts the matching fields from a Claude API response. GJSON is the path syntax it expects. Because the extraction is built into the command, a separate `jq` step after the call is unnecessary, which is one of the differences between using `ant` and calling the API with `curl`.